The outreach-composer skill, part of Anthropic's Small Business plugin in the GitHub repository anthropics/knowledge-work-plugins, includes a reference file at `small-business/skills/outreach-composer/reference/gotchas.md`. The file describes its contents as "The failure modes that get an owner to stop using this skill after one bad draft." Each entry, called a gotcha, has three parts: a short explanation of why the mistake matters, a bad approach that shows the mistake, and a good approach that shows what Claude should do instead. Topics include compliment openers, empty follow-ups and sending without explicit approval.